**Step 2 of the S&P Global tear-sheet workflow: the audience reference file**

Step 2 of the S&P Global tear-sheet skill (anthropics/financial-services) has Claude read the reference file in the skill's directory that matches the chosen audience. Every such file defines sections, a query plan, formatting guidance and page length defaults for that kind of company tear sheet.

- Equity Research: `references/equity-research.md`
- IB / M&A: `references/ib-ma.md`
- Corp Dev: `references/corp-dev.md`
- Sales / BD: `references/sales-bd.md`